**Can't delete the storage destination for our old EFS bucket. Cut access on the cloud side instead?**

*The retention period ended for all of its contents, so it seems harmless.*

Don't remove the access yet. After you stop using a customer-owned bucket with Enterprise Frontier Safeguards (EFS, in beta), the step to take is deleting its storage destination, if you can. Since you can't, talk to your Anthropic account team first, and leave Anthropic's access to the bucket in place until you've done so.

The age of the data doesn't create an exception. The rule to contact your account team before removing access applies even once everything in the bucket is past the retention period.